**What October 15, 2026 means for Enterprise organizations**

October 15, 2026 is the date on which Claude Design turns on by default for Enterprise plans. Owners of an Enterprise organization don't have to wait, because they can enable it themselves before then. A Team organization has no such date to watch, since the feature is already on by default there. Beyond Team and Enterprise, the Free, Pro, and Max plans also include Claude Design.